# More output tokens and a lost cache after silencing a thinking error

Higher output token counts and an invalidated prompt cache can follow one quick fix for the Claude API's "bound to a different conversation" error. When thinking blocks are discarded, a model with preserved thinking, `claude-sonnet-5-5` for example, can't see that reasoning anymore and may use more tokens to work it out. The cache stops being valid from the earliest discarded block onward. Latency and the quality of output can be affected too. The fix in question is `prefix_mismatch_behavior` set to `"drop_block"`, sent with the beta header `thinking-binding-controls-2026-08-01`.